**Navigating the `/diff` viewer in Claude Code**

The `/diff` viewer, which shows your uncommitted changes in Claude Code, can open in two layouts with different controls:

- **Above the prompt:** the up and down arrows move between files, and Enter opens the selected one.
- **As a panel beside the conversation:** clicking a file jumps to it.

The panel has one behavior to remember. It hides test files and generated files until you click their count line.